**When nobody knows yet whether the task is solvable**

A robotics lab is building an agent that diagnoses failed test runs from long logs. The team isn't sure any model can do it, so intelligence matters most. The capability-first approach fits: start with a highly capable Claude model, then optimize for efficiency.

1. Implement with Claude Opus 5.6.
2. Optimize prompts using the Prompting Claude Opus 5.6 guidance.
3. Evaluate whether performance meets the requirements.
4. As the workflow is refined, try a lower effort level or a more efficient model. Effort is the parameter that trades intelligence for speed and cost.
5. Move to Claude Fable 5.2 if evals at `xhigh` or `max` effort still fall short on demanding reasoning or long-horizon agentic work.

For the lab, step 5 applies only after its evals (tests on its own logs) have run at those high effort levels and the diagnoses still miss.